**Keeping buggy code apart from documentation when asking Claude to debug**

A debugging request to Claude often contains both the broken code and documentation for the library involved. Pasted together without labels, it is unclear which content is the code to fix and which is the reference. Giving each its own pair of XML tags resolves this, as in this Python case:

```
<my_code>
from datavortex import Pipeline, DataSource

def process_data(input_file, output_file):
    pipeline = Pipeline()
    source = DataSource.from_csv(input_file)
</my_code>

<docs>
# Creating a data source from data vortex
csv_source = DataSource.from_csv("data.csv")
</docs>
```

Claude then knows that `<my_code>` encloses what to debug and `<docs>` encloses the guidance.